A bioinformatician on Linux has hidden a large directory from her pipeline but re-allowed one entry in it, which is really a shortcut to reference data. She wants to know what the pipeline will see.

Anthropic Sandbox Runtime (srt) binds an `allowRead` entry that is a symlink back at its own name. The target's own path stays hidden, and its contents are reachable only through that name. If a `denyRead` entry or a credential mask overlaps the target (at it, inside it or covering it), the deny wins and the name is absent inside the sandbox. Some things do not count as overlaps: the denied directory the carve-out is being restored into, anything above it, and entries that deny nothing, such as one naming a missing path or a file that an `allowRead` entry lifts.